**Intake form: adding an MCP server to a Claude Enterprise MCP tunnel**

Tunnel operators can ask each requesting team these five questions. The note under each one explains how to judge the answer. The proxy is the part of your deployment that connects to MCP servers, and the tunnel client is the part that connects to the tunnel.

**1. What address does the server listen on?**
Accept an IPv4 address only, because the proxy uses no other IP version. If the address falls outside the RFC 1918 private ranges, which are the only ranges allowed by default, allow another address range first. Otherwise the proxy won't connect, and its log shows `IP validation failed`.

**2. How many routes do you need, including any for an OAuth authorization server?**
Add the answer to the tunnel's current total. The ceiling is 100, and authorization server routes are included. Exceeding it blocks the tunnel client from connecting, which takes down all of its routes along with the new ones.

**3. How long does your slowest tool run?**
The answer has to be 240 seconds or less, the call length allowed by the size and timeout limits for connectors.

**4. What happens if that tool is called twice with the same input?**
The tunnel client's connections close routinely, at any time of day, and a call in progress can fail when they do. The member or Claude must resend it. Longer calls carry more risk, so long-running tools need to tolerate a repeat.

**5. Have you told your users that they will sign in?**
Each member does an OAuth sign-in to the server. Auto-connect with Enterprise Managed Auth is unavailable through a tunnel.